# Troubleshooting: the cloud metadata server still answers a Claude Code runner

**Applies to:** self-hosted Claude Code runners behind the self-hosted Agent Proxy (public beta).

**Symptom.** A cloud metadata address responds from a runner that you meant to block from it.

**Goal.** The block targets the account or pod that sessions use, and not the machine as a whole. Once it works, sessions no longer receive credentials served from the metadata server.

**If the runner is in Kubernetes.** Your cloud's control does the blocking, and under such a control an address can keep answering. The egress check script only tests example metadata addresses. Verify the block by asking for credentials as your cloud's documentation describes, and check that you receive no credentials and no token.

**If the runner runs directly on a VM.** Find out whether the cloud firewall is your only layer. A network firewall outside the VM is the main egress control when you have one. It allows outbound traffic just to the proxy and to hosts that the VM's own services depend on, such as your secret manager, plus the Anthropic API while direct access to it is open. A cloud's firewall can nevertheless leave that cloud's DNS resolver and metadata server open.

**Fix for the VM.** Apply the runner egress rule, the outbound rule for runners, with nftables on the VM as a second layer. Without a network firewall it is the sole layer. The rule refuses metadata addresses for the runner's user on both IPv4 and IPv6 and leaves other accounts their access. Alongside it, block the kernel modules `smc` and `rxrpc`, and switch off both Multipath TCP and the kernel's own DNS lookups.